**404 from a covered model in our eligible-customer workspace. Did we misconfigure something?**

Not necessarily. That result is what you see until access with zero data retention (ZDR) is on. The check itself is one request, sent through the workspace for eligible end customers, to a model that your Platform Zero Data Retention terms cover. Before access is on, it returns either a `404` or the `400` error for model-specific data retention requirements.

Resist the tempting fix: don't turn on 30-day retention in that workspace to clear the error. If the error continues, contact your Anthropic account team. This test request is part of the access check on the Claude API, Claude Platform on AWS, and Claude Models on Google Cloud (Anthropic managed).